**Q: I want Terraform to create a blank memory file in my store. Since `content` is required on `anthropic_beta_memory`, I assume I can just give it an empty string. Is that right, and is there an upper limit too?**

Yes, that works. In the Anthropic Terraform provider, passing `""` as `content` creates an empty memory, meaning a text document with no text at the path you chose:

```terraform
resource "anthropic_beta_memory" "example_beta_memory" {
  memory_store_id = anthropic_beta_memory_store.example_beta_memory_store.id
  content         = ""
  path            = "/projects/foo/notes.md"
}
```

At the other end, `content` holds UTF-8 text with a maximum size of 100 kB, which is 102,400 bytes. The limit is stated in bytes, not in characters.